**Editing one field of an organization's webhook endpoint**

To change part of an existing webhook endpoint without resending everything, a caller of the Claude beta API sends only the fields to be changed to `POST /v1/organizations/webhooks/{webhook_endpoint_id}`; fields left out keep their values. This is Update Organization Webhook Endpoint. On that same path, `GET` fetches the endpoint by ID and `DELETE` deletes it. A new endpoint comes from `POST /v1/organizations/webhooks` (Create Organization Webhook Endpoint), and all of the organization's endpoints are returned by `GET /v1/organizations/webhooks` (List Organization Webhook Endpoints).